Policy entries for Claude Code built-in tools such as `CronCreate` or `LSP` used to be dropped in third-party (3P) deployments of Claude Desktop. That stopped with v3.1623.0, released on 2026-10-20: any built-in tool name published by Claude Code became acceptable. The setting that holds these entries, and that the release changed, is `builtinToolPolicy`.